Halfway through booking a conference room for his team, office assistant Omar sees Claude pause and show a card naming the booking site. He stored those credentials last week and isn't sure what to press.

The card appears because the login uses "Ask every time," the default mode of Claude's saved logins, which are in beta and rolling out gradually on Pro, Max, and Ultra plans in the US. Omar should first read the site and the username shown and make sure they're the ones he expects. To proceed, he selects "Allow once" and then verifies his identity with his passkey, using his face, fingerprint, screen lock, or phone.

The card has two alternatives. "Enter manually" lets him type the details himself instead of using the stored ones, and "Deny" refuses the sign-in.